Mei runs renewals for a Zoom partner. She wants a dashboard showing which customers are paying, which are still trying the product, and how a particular customer's plan has changed over time. Her engineer asks whether trials and paid plans need separate permissions.

They share one. According to the granular OAuth scopes reference in the Zoom plugin for Claude, found in the anthropics/knowledge-work-plugins repository, every Zoom Commerce Subscription endpoint is paired with the same granular scope (the permission string for an endpoint): `zoom_commerce:read:subscription:admin`.

The five endpoints under that scope get subscription details for a given subscription number, get subscription changes or versions for a given subscription number, get paid subscriptions for a Zoom partner, get trial subscriptions for a Zoom partner, and get trial details for an end customer by their Zoom account number or the trial ID. Each panel of Mei's dashboard maps to one of them.